A program director at a mid-sized relief charity wanted to know whether any large humanitarian group had tried an AI assistant across many teams at once, and whether staff found it useful. Her board would not be moved by one enthusiastic team.

Anthropic's "Claude for Nonprofits" Q&A with Prosper Global gives her a case at scale. Prosper Global is a global humanitarian organization that runs more than 200 programs across 35+ countries. The Q&A covers its Claude pilot, which spanned 13 teams, and reports that 98% of pilot users said their workflows were faster with Claude.

For the board paper, the director should present the figure as it was gathered: it reflects what pilot users reported about their own workflows, and it applies to the people in that 13-team pilot. The interview was with Nayid Orozco, Prosper Global's AI Solutions and Delivery Manager.